**Q: I was told the Claude Code plugin is mandatory for customizing Claude for commerce. True?**

False. The plugin is one route, and adapting the open-source reference by hand is the other. The manual route has three jobs:

1. **Backend.** Implement the shopping or the merchant backend interface over your services. This interface is how the agent reaches your systems, such as catalog, cart, and orders for the shopping agent, or analytics, inventory, and pricing for the merchant agent.
2. **Flags.** Use the configuration flags to switch off systems that you don't have, which drops their tools and prompt lines.
3. **Identity.** Set your brand name, assistant name, and voice.

The backend guide in the Claude for commerce repository helps with the first job.